The Meeting SDK Android 5-Minute Preflight Runbook, part of the partner-built Zoom plugin for Claude, carries a warning about names: "SDK/API names can drift by version." Its advice is to validate the current names against the docs or raw docs before a release. It lists official documentation at https://developers.zoom.us/docs/meeting-sdk/android/ and raw copies under `raw-docs/developers.zoom.us/docs/meeting-sdk/android/`.